**Script values for a pod and for a VM**

Rafael supports two customers who route Claude Code sessions through their own proxy. One runs it in Kubernetes and the other on a virtual machine. Both need new certificates, and he is unsure which script values change between them.

Replacing a certificate authority (CA) for Claude Code's self-hosted Agent Proxy uses the CA script on both platforms.

**In a Kubernetes pod**, Rafael runs the script with the pod's `DEST` and `OWNER` values. He puts the new files in a new Secret, points the pod at it, and waits for the rollout.

**On a VM**, he sets `PROXY_SAN` in the script to the address that runners connect to.

In both cases, every runner must trust the new CA beside the old one first, and the old files stay until a session works through the proxy.